**Q: I'm an Approved User on our company's Red Team Access grant and I'd love to check on things from my own laptop at home. It's fully patched. Allowed?**

No, even when it is fully patched. Red Team Access in Anthropic's Cyber Verification Program requires Approved Users to reach the Granted Workspace, the workspace covered by the grant, only from devices that the customer organization controls. Personal devices are excluded.

The device has to meet two conditions together: your organization controls it, and it receives automatic or regularly scheduled operating-system updates. A personal laptop fails the first condition, and a company device with no automatic or scheduled updates fails the second. Use a company-controlled device that meets both.